**Backup, stop, delete: finishing a leak response mid-upgrade**

Suspecting a leak and rotating the encryption key doesn't stop someone from signing workers' tokens for self-hosted Claude Managed Agents with the earlier key plus an old backup. The upgrade has a slot for closing this, right after you back up the database. All servers must be down first. With Docker Compose that means `docker compose stop cma-server` in the old directory, or `cma-onprem` for 0.15.0 or earlier. A single statement then makes the new release generate a different signing key at startup: `DELETE FROM store_config WHERE key = 'worker_token_key';`.